**Matching text editor result fields to their block types**

Field names reveal which text editor result a Claude Messages API response contains. The boolean `is_file_update` belongs to `text_editor_code_execution_create_result`. The nullable group `lines`, `old_start`, `old_lines`, `new_start`, and `new_lines` belongs to `text_editor_code_execution_str_replace_result`. A `content` string paired with `file_type` (whose values are `"pdf"`, `"image"`, and `"text"`) and the nullable numbers `start_line`, `num_lines`, and `total_lines` belongs to `text_editor_code_execution_view_result`.